**Recording required and optional tools for a slash command**

Required and optional tools can be told apart inside a distributed Claude Code slash command by listing them in an HTML comment (`<!-- ... -->`) under separate `Required:` and `Optional:` labels. A sample of this lists git 2.0+ for version control and jq 1.6+ for JSON processing as required. It lists gh, the GitHub CLI, for PR operations and docker for containerized tests as optional, and closes with this line:

```markdown
Feature availability depends on installed tools.
```

The recommendation and the sample are in `marketplace-considerations.md`, a reference of the command-development skill in the anthropics/claude-plugins-official repository.